An IT administrator supports an engineering group with mixed hardware. Some people have older Intel Macs, some have ARM Macs, several run Linux, and a few use Windows. Before recommending a Claude Code plugin for Endor Labs security scanning, he needs to know whether it covers all of these machines and how people will sign in.

The Endor Labs Agent Kit plugin supports macOS on both Intel and ARM processors, Linux, and Windows, so every machine in his group is on a supported platform. For signing in, the plugin handles authentication in two ways: browser-based OAuth, or API key credentials. Authentication is one of the tasks the plugin automates for endorctl, the Endor Labs CLI, together with installation and configuration. A user can begin it with the prompt "install and authenticate with Endor Labs".